The oss-review skill in the ip-legal plugin of Anthropic's claude-for-legal repository tells Claude to close each open source license review with a next-steps decision tree, following the `## Outputs` section of the plugin's CLAUDE.md. The options are to be customized to what the review just produced. Five default branches exist (draft the X, escalate, get more facts, watch and wait, something else), and the skill calls them "a starting point, not a lock-in." As it puts it, "The tree is the output; the lawyer picks."